**Removing the message queue from an older client**

Some chat front ends park whatever the user types until all pending tool calls have been answered. That holding step is unnecessary in a Claude Managed Agents (beta) session created with async tools, where the agent keeps working and handles messages during open calls. Forward the text right away, without assuming that the reply will precede the tool's result, since other orders are also correct. The code to revise is the branch that delays messages at `requires_action`, the idle state in which calls await the client.